Halfway through a long refactoring job, a backend engineer noticed that Claude Code had gone back to asking him for permission, as it does in Manual mode. He had started the session in auto mode, where a classifier model approves or blocks actions in his place, and he assumed the setting had been lost.

Nothing was lost. Auto mode pauses itself when the classifier blocks an action 3 times in a row, or 20 times in total. Once either threshold is reached, Claude Code goes back to showing permission prompts so that a person can decide. To get auto mode running again, he approves the action in the prompt, and that approval resumes auto mode. He doesn't need to restart the session or reselect the mode.